**Platform Zero Data Retention terms: the risk of early acceptance**

The **Platform Zero Data Retention terms** carry a timing risk for a company that offers zero data retention (ZDR) to its own customers ("end customers") on Claude Platform. Accepting them too early can give ZDR to end customers who aren't eligible for it. Before accepting, read the guidance titled "Separate eligible traffic," which concerns keeping eligible end customers' traffic apart from other traffic.